**How an MCP client decides how to parse a prompt listing**

A Model Context Protocol (MCP) client that gets a result from `prompts/list` needs to know what type of result it holds before parsing it. Under specification 2026-07-28, that signal is the `resultType` field, which is mandatory (MUST) for every server implementing this version. Servers built on earlier protocol versions predate the field and omit it. In that case the client MUST assume the value `"complete"`, handling the older server's result exactly as if it contained this line:

```json
"resultType": "complete"
```